Stray `<thinking>` tags kept appearing in the captions that a social media scheduler drafts with Claude Opus 5. The developer, who has to keep reasoning off for this feature, tried to fight them by adding "never reason, skip all deliberation" to the prompt and stripping leftovers with a regular expression.

That added sentence works against its purpose. When thinking is off on the Claude API, instructions that tell the model not to think make internal tags such as `<thinking>` more likely. If tool calls or tags show in the text and thinking must stay off, the step to take is removing every such instruction and leaving the request setting to do the job.

The advice covers Claude Opus 5 with `{"type": "disabled"}` and Claude Sonnet 5.5 with `{"type": "between_tools"}`. Where thinking doesn't have to stay off, adaptive thinking at a lower effort level is the fix to use.